**I've seen three names, `reminder_stripped`, `history_block_stripped` and `block_inserted`. Are they one bug or three?**

They are one family. All three are diagnosis patterns from preserved thinking on the Claude API, which requires the history before a replayed `thinking` block to stay unchanged. Each involves a per-turn text block in a user turn.

Either your harness injected the block into a user turn and removed it on the next request, or it added a block to a turn that had already been sent. The accompanying kind is `blocks_removed` or `blocks_inserted`.

Search your code for a regex that strips reminder tags from history, or a helper that injects text before the call and strips it afterwards. Once such a block has been sent, leave it in place.